To find out whether modernized code still behaves like the legacy code it replaces, Claude Code users of the code-modernization plugin can get an independent re-check that ends in one of three verdicts per module: PROVEN, PARTLY PROVEN or NOT PROVEN. The arguments are `<system> [module]`, so the system is named first and a single module may follow. That check is the `/code-modernization:modernize-verify` command, kept in Anthropic's anthropics/claude-plugins-official GitHub repository.